"Cloud scheduled task" is the term that Claude Code adopted in version 2.1.332 (November 25, 2026) in place of "routine" and "cloud schedule". The new wording appeared in three places: the `/schedule` command, permission prompts, and the cloud offer made by `/loop`. The `/routines` command still worked after the change.